Something you added to Claude can be available in several places and still behave differently in each one. A plugin, which packages skills, MCP connectors, commands, and agents as one unit, is saved to your account, so Cowork and Claude Code have it without a second install. Being available doesn't mean that every part runs. Hooks and agents are skipped in chat unless the conversation uses the unified Claude experience, where chat and Cowork are combined. This is why plugin feature support is documented per platform, covering chat, Cowork, the desktop app, and Claude Code, and why you should check the one you use.